Bringing a swaps/trade clearing account to a net of zero under ASC 845 (Nonmonetary Transactions) means repricing swap inflow legs, and in the TRES Finance plugin for Claude Code that job belongs to `tres-asc845-swap-reprice-skill`. User confirmation comes before any `setManualFiatValue` call is applied. Ahead of that point, the skill fetches subtransactions over MCP (Model Context Protocol) and uses its bundled Python scripts for preview and mutation planning.